**Claude says "Approaching weekly limit." Am I locked out?**

*New user here, and this message just showed up while I was chatting.*

No, that message is a warning. Claude shows it when you are getting close to one of your plan's usage limits. For the session limit the text reads "Approaching session limit," and for a weekly limit it reads "Approaching weekly limit." When the percentage is available, Claude replaces that wording with the amount you have consumed so far, for example "You've used X% of your weekly limit," where X is your figure. Either form tells you that a limit is near, not that you have reached it.